The Claude for Government desktop client comes with two security documents that are available under NDA (non-disclosure agreement) through Anthropic's trust center. One is the formal change notification that FedRAMP requires Anthropic to provide, containing details associated with the change. The other is a penetration-test summary for the new client. On July 7, 2026, Anthropic said follow-up penetration-test summaries would be provided once available.